**Recipe: a one-line trace for each block of a beta reply (Anthropic C# SDK)**

While debugging an agent built on `client.Beta.Messages.Create`, a short description of every returned block is handy. The helper below takes a `BetaContentBlock`, the union type of the items in `BetaMessage.Content`, and handles the variants this agent cares about. The agent has a tool whose arguments are `sku` and `quantity`.

```csharp
static string Describe(BetaContentBlock block)
{
    if (block.TryPickToolUse(out BetaToolUseBlock? tu))
        return $"tool call: {tu.Input["quantity"].GetInt32()} x {tu.Input["sku"].GetString()!}";
    if (block.TryPickCompaction(out BetaCompactionBlock? compaction))
        return $"compacted: {compaction.Content is not null}";
    return "other block";
}
```

Two branches deserve comment. Tool arguments come as `IReadOnlyDictionary<string, JsonElement>` in `Input`, so each one is fetched by key and unpacked with a method like `GetInt32()` or `GetString()`. The compaction branch reports only whether `Content` is present. A trace is a log, and compaction content can contain secrets, so it stays out of logs and off the screen.

To extend the helper, add a `TryPick*` branch per variant. The union has 18. Apart from `ToolUse`, the tool group offers `ServerToolUse`, `WebSearchToolResult`, `WebFetchToolResult`, `AdvisorToolResult`, `CodeExecutionToolResult`, `BashCodeExecutionToolResult`, `TextEditorCodeExecutionToolResult` and `ToolSearchToolResult`. MCP contributes `McpToolUse`, `McpToolResult` and `McpToolListing`. The remaining group holds `Compaction`, already covered, along with `Text`, `Thinking`, `RedactedThinking`, `ContainerUpload` and `Fallback`. Anything without its own branch falls through to "other block".